Evaluating AI vendors, grasping competitive implications, judging return on investment in terms specific to retail, and weighing innovation against brand integrity are all strategic decisions. For that reason they form the recommended AI curriculum for a retailer's top officers: the Chief Executive, Chief Financial, Chief Marketing, Chief Operating and Chief Merchandising Officers. The recommendation is Anthropic's, made in its Enterprise AI Transformation Guide for Retail under the learning journey for executive leadership.